**Making a Code tab backdrop move with the pointer**

Suppose you want a light that trails the mouse behind the conversation in the Claude Desktop app's Code tab. A Claude Code mod gets this effect from two parts: an `Svg` that supplies the still picture, and a file of GPU code that works out a color for every pixel. The app layers the computed result over that `Svg`. The element joining the two is `Shader`, which names the shader file and holds the single `Svg` as its child. Check that the Code tab runs Claude Code v2.1.326 or later before you use it.